The developer behind a university library's catalog helper has finished moving every install of the library's MCP tunnel stack to a fresh credential. She now wants the previous one switched off and isn't sure where that happens.

In Claude Enterprise, that credential is the connect token, which the tunnel client reads at startup, and revoking it is a job for an Owner, meaning an Owner or Primary Owner. She asks the Owner to:

1. Open the tunnel's page from **Organization settings > Tunnels** in claude.ai.
2. Find the old token by its partial **Token** value.
3. Select **Revoke** in that token's three-dot menu.

She sends the request only once no install uses the old token, since revocation disconnects any install still on it. If the tunnel's page shows a **Beta** badge or **Beta token**, or lacks **Connect tokens**, it is a research preview tunnel, and "Upgrading from research preview" comes first.